To shut out Claude Managed Agents sessions from the moment an operator acts, the openshell-policy reference (in anthropics/claude-quickstarts, built on NVIDIA OpenShell) puts the decision in its ledger first. The entry can cover a single session, all sessions of one agent, one environment or one profile, or everything. Once it exists, `grow` makes no decisions on access proposals for those sessions, and the dispatcher turns them away, because it runs `agentpolicy stopped` ahead of creating, reusing or restarting a sandbox. This scoped ledger entry is called a stop, and `agentpolicy stop` is the command that records it.